**Side by side: a standard request and a beta request in Java**

Beta features of the Claude API appear before general release so that developers can test them and give early feedback. In the Anthropic Java SDK, most are reached through the client's `beta()` method. The table compares a standard message request with a beta one.

| | Standard | Beta |
|---|---|---|
| Entry point | `client.messages()` | `client.beta().messages()` |
| `MessageCreateParams` package | `com.anthropic.models.messages` | `com.anthropic.models.beta.messages` |
| Result type | `Message` | `BetaMessage` |
| Feature switch | none | `.addBeta()` with the feature's beta header |

This request turns on the context editing beta for Claude Opus 5.6:

```java
import com.anthropic.client.AnthropicClient;
import com.anthropic.client.okhttp.AnthropicOkHttpClient;
import com.anthropic.models.beta.AnthropicBeta;
import com.anthropic.models.beta.messages.BetaMessage;
import com.anthropic.models.beta.messages.MessageCreateParams;
import com.anthropic.models.messages.Model;

AnthropicClient client = AnthropicOkHttpClient.fromEnv();

BetaMessage message = client.beta().messages().create(
    MessageCreateParams.builder()
        .model(Model.CLAUDE_OPUS_5_6)
        .maxTokens(1024L)
        .addBeta(AnthropicBeta.CONTEXT_MANAGEMENT_2025_06_27)
        .addUserMessage("Hello, Claude")
        .build());
```

Both `Model` and `AnthropicBeta` look like enums here but are open classes. For a beta header newer than your SDK version, `AnthropicBeta.of("some-new-beta-2026-01-01")` builds the value from a string, and `Model.of("some-new-model")` does the same for a newer model. The factory accepts any string.

Use a typed constant whenever one exists, as the request above does, since constants supply auto-complete and deprecation warnings. `of(...)` is mainly for undocumented values and for those still waiting on an SDK release.